Suppose a self-hosted worker for the Claude Managed Agents beta passes a tool call to an MCP server that it wraps, and the server never answers. If you set no timeout on the worker's MCP client, the call keeps hanging and no error tool result appears for a while. The error comes only when a fallback limit is reached, after 325 seconds in Python and Go or about a minute in TypeScript. That fallback limit is called the backstop.